Updating the hours, address or open status on a Google Business Profile is possible from Claude, as is updating details, categories, services, service areas and attributes. Review replies, adding or removing photos, and publishing, editing or deleting posts are covered too. These actions come from Windsor.ai for Social Media, whose marketplace listing says Claude gets the user's confirmation before each change.